A developer building a citation checker for student essays has moved to `web_fetch_20260318`, the latest version of Claude's web fetch tool for retrieving webpages and PDFs. He wants Claude to read each cited page as fetched, without first running code that pares it down. His stopgap is a prompt sentence asking Claude not to trim anything.

A tool setting handles this. The paring is called dynamic filtering, and it is used by `web_fetch_20260209` and later versions. Setting `"allowed_callers": ["direct"]` on the tool definition in the Messages API request turns it off:

```json
{
  "type": "web_fetch_20260318",
  "name": "web_fetch",
  "allowed_callers": ["direct"]
}
```

The same setting is relevant to zero data retention (ZDR). Dynamic filtering is the reason these versions are not eligible for Legacy ZDR or EFS ZDR by default.